**Q: Does the Claude Cookbooks `model-check` review lump every older model together as "outdated", or is there some finer distinction?**

There are two categories, and Claude is told to say which one it found. The `model-check` command in anthropics/claude-cookbooks, which checks Claude model references in a pull request's changed files, defines them this way:

- **Superseded**: the model is still served, but a newer model exists in the same family.
- **Retired or deprecated**: the model-deprecations page lists the model as Retired or Deprecated.

Each category gets different handling. A superseded model normally draws a recommendation to update to the latest model in its family. A retired or deprecated model is flagged as must-fix, because requests to it fail now or will fail after the retirement date.